Hana dispatches many Claude Code tasks and wants most of them to start in their usual permission mode. Occasionally, after reading one task's progress, she would like to let just that one proceed without approvals.

Agent view, the research preview for managing background sessions, has a flag that offers the mode without turning it on:

```bash
claude agents --allow-dangerously-skip-permissions
```

Passing it shows the bypass disclaimer. Once Hana accepts, `bypassPermissions` becomes available in the `Shift+Tab` cycle of each session she dispatches from the view, but the sessions don't start in that mode. She can attach to a row and cycle into it for the session she picks.

The similarly named `--dangerously-skip-permissions` differs: it applies `bypassPermissions` to the sessions launched from the view. In that mode, a session she isn't watching can act without approval.